`supplier-escape-to-alternate-source`, part of Anthropic's Claude for Manufacturing plugin, treats sourcing an alternate supplier as insurance. Its reasoning is that production stops when a part has exactly one qualified supplier and that supplier has a quality problem. The skill places the value in starting early, and it is explicit about a limit: qualifying an alternate takes weeks to months, and nothing in the chain shortens that period.